What you learn about the Claude Managed Agents API carries over when the service moves to your infrastructure. Scripts and applications still use the SDK or the `ant` CLI, and the general Managed Agents documentation still applies, apart from exceptions listed as differences from the hosted service. This works because Anthropic's running of the service and your running of it expose one API. The former is called the hosted service, and the latter, which has a database of its own, is called your server.